Who pays when people use Claude Code inside another company's product? The end users do, directly, under their own agreements with Anthropic or with the applicable third-party inference provider. Each of them signs in with a personal credential: an Anthropic API key, Claude subscription plan credentials, or a credential for Amazon Bedrock, Google Cloud's Agent Platform, or Microsoft Foundry. Absent a different mutual agreement with Anthropic, this follows from the hosting condition that customers may not pay for, resell, or intermediate Claude usage for their end users.